**Staying signed in for a nightly job**

Diego runs a reporting job that pulls sales data each night through his colleague Amara's Model Context Protocol (MCP) server. The access token expires and someone has to sign in again. Amara offers to add `offline_access` to the scopes her server advertises, hoping clients will then get a renewable login.

What Diego wants is a refresh token, a credential used to obtain new access tokens. The 2026-07-28 revision of the MCP specification added guidance on it (SEP-2207), with one part for each side:

- Clients that want refresh tokens SHOULD list `refresh_token` in their `grant_types` metadata.
- MCP servers SHOULD NOT include `offline_access` in the `WWW-Authenticate` scope or in their Protected Resource Metadata.

So the change belongs in Diego's client, which adds `refresh_token` to its `grant_types`. Amara leaves `offline_access` out of both places.